How long does a credential stay valid, and what ceilings apply? An administrator planning an MCP tunnel rollout in Claude Enterprise should expect definite answers to both questions, because the credentials come with set lifetimes and the feature has set maximums. These are worth looking up before writing a rotation schedule or sizing a deployment. The two subjects are grouped under one heading for MCP tunnels, Limits and credentials.